**How the Claude Code `telemetry` mod decides which calls go through**

The `telemetry` mod is one of the plugins that ship inside Claude Code. A mod keeps its behaviour in a hooks module, which attaches functions to the engine's events. This mod handles `$.telemetry.log` and `$.telemetry.mark`, the two calls with which a plugin records an analytics row or marks one use of a feature, and it does so in two layers.

The upper layer is a gate, hooked on `telemetry.*`. A `telemetry.log` entry addressed to `collector`, the telemetry collector an operator configured, goes on whoever the caller is. For the remaining calls, the caller matters. One in the built-in tier, or the engine itself, goes on, and so does a row or mark from an official plugin. Every other caller is refused. If the gate throws, that also counts as a refusal.

Below the gate sit the hooks on `telemetry.log` and `telemetry.mark`. They check the entry, queue its row and answer `{ value }`. An entry that breaks a rule gets `{ deny }` with the reason instead, so the promise the caller holds rejects and names that reason.

The gate's rules match the audience the mod is built for. Claude Code's CLI seats the mod itself, on every build whose own analytics are on, and nowhere else. There it serves the plugins bundled with the CLI and the official ones, and it refuses the rows and marks of every other caller.